A `cma-values.yaml` for the sandboxes of self-hosted Claude Managed Agents on GKE names the platform, your image registry, the release version and the egress rules:

```yaml
platform: gke
release: 1.2.3
image:
  registry: us-docker.pkg.dev/my-project/cma
egress:
  mode: publicInternet
  clusterCIDRs:
    - 203.0.113.10/32   # the cluster's API endpoint
  cmaServer:
    pods:
      namespace: cma-server
      matchLabels:
        anthropic.com/role: server
    port: 8400
```

`egress.cmaServer` opens the path to your servers. Under `publicInternet`, sandbox code can send anything it can read to the internet. Replace the registry, version and address with your own, then apply the file:

```bash
helm install cma kubernetes/chart --namespace cma -f cma-values.yaml --wait
```